**Latency budget**

A latency budget, as the Claude Cookbook's Python recipe "Multi-agent teams under latency pressure and budgets" defines it, is a second number on the clock line that agents see before each turn: `[elapsed 252s / 600s]`. The first figure is elapsed time and the second is the budget, both in seconds, and the team paces itself against them. No prompt text explains the budget, so that number is all any agent is told about it. The code displays the budget and never enforces it. The default model is `claude-fable-5-1`; Claude Opus 5 and earlier are not fully tested.